**Letting the model try again after an auto mode denial**

When the auto mode classifier in Claude Code blocks a tool call, the model normally sees the rejection message and the denial holds. A hook can't overturn the denial, but it can have Claude Code append a conversation message saying that a retry is permitted. Returning nothing, or `retry: false`, leaves the original rejection in place, and the signal has no effect on denials that had no classifier verdict. To send it, return this from a `PermissionDenied` hook:

```json
{"hookSpecificOutput": {"hookEventName": "PermissionDenied", "retry": true}}
```